**Questions new tenant administrators ask about Claude for Government setup**

*Who is the tenant setup wizard meant for?*
It serves tenant administrators who have just been handed a new Claude for Government deployment. It leads them through what everyone else depends on: a verified email domain, an identity provider connection, at least one organization, seats for it, and a routing rule that puts people in it.

*Where do people go to sign in after single sign-on is connected?*
They start from a Claude app or the web portal, and Claude for Government forwards them to the agency's provider. The wizard's Single sign-on step has **Test sign-in** for verifying this.

*Must I set up SCIM?*
No. The Provisioning step can be skipped, though it is highly recommended. If your identity provider supports SCIM, connecting it means accounts get created automatically.

*My provider wants the SCIM base URL. Which value is that?*
Use the one that the Provisioning step calls **Tenant URL**. The provider's side need not be complete before you go to the next step.

*The Seats and spend caps step reports no seats to distribute. Am I stuck?*
You can continue. Each organization will then need its own seat tier (the setting that determines a person's spend limits) before its members can use Claude.

*Will a domain routing rule affect my own account?*
It will if it covers your address. At your next sign-in you join the rule's organization as a User, without losing tenant administration.